**Q: I'm new to Anthropic's financial-services repo. Once the earnings-reviewer plugin has figured out which quarter is the latest, what does it collect next?**

That work is Step 2, "Gather Earnings Materials," in the workflow of the plugin's earnings-analysis skill. The step begins only after Claude has searched for and confirmed the latest quarter, and it tells Claude to search for and open the actual documents instead of relying on training data. The materials fall into three groups. Primary materials are required: the press release, the 10-Q or 10-K filing and the call transcript. Supplemental materials, such as investor slides, are gathered if available. Reference materials, such as prior results and consensus estimates, are collected for comparison.